Everything on by default, with two exceptions for web access: that is a common shape for the built-in toolset in Claude Managed Agents when a task has no use for searching or fetching pages. The default is written in Python as `"default_config": {"enabled": True, "permission_policy": {"type": "auto"}}`. The exceptions are `{"name": "web_fetch", "enabled": False}` and `{"name": "web_search", "enabled": False}`, listed under `"configs"`. All of it belongs to one item in the `tools` list passed to `client.beta.agents.create`, the item whose `type` is `agent_toolset_20260401`.